# Code Review: Calling PubMed from the Messages API in Python

A developer submitted this request, written with the Anthropic Python SDK. It is meant to let `claude-sonnet-5-5` search PubMed through the MCP connector, the Messages API feature that connects a request to an MCP server.

```python
response = client.beta.messages.create(
    model="claude-sonnet-5-5",
    max_tokens=4096,
    messages=[{"role": "user", "content": "Find recent papers on CRISPR gene editing in cancer treatment"}],
    mcp_servers=[{"type": "url", "url": "https://pubmed.mcp.claude.com/mcp", "name": "pubmed"}],
)
```

**What is right.** The call uses `client.beta.messages.create`, and the `mcp_servers` entry points to the correct PubMed MCP server address, `https://pubmed.mcp.claude.com/mcp`.

**Comment 1: the beta flag is missing.** Using PubMed this way requires an Anthropic API key and the header `anthropic-beta: mcp-client-2025-11-20`. In Python, the header's value goes in the `betas` list.

**Comment 2: there is no toolset.** Add a `tools` entry of type `mcp_toolset` whose `mcp_server_name` is `"pubmed"`, the same name that the server entry uses.

The revised request:

```python
import anthropic

client = anthropic.Anthropic()

response = client.beta.messages.create(
    model="claude-sonnet-5-5",
    max_tokens=4096,
    messages=[{"role": "user", "content": "Find recent papers on CRISPR gene editing in cancer treatment"}],
    mcp_servers=[{"type": "url", "url": "https://pubmed.mcp.claude.com/mcp", "name": "pubmed"}],
    tools=[{"type": "mcp_toolset", "mcp_server_name": "pubmed"}],
    betas=["mcp-client-2025-11-20"]
)
```

**Comment 3: plan for rate limits.** The PubMed server limits requests in order to comply with the guidelines of NCBI, whose databases supply the data. If the application receives a rate limit message, it should wait briefly and then try again.